**Keeping usage history when a customer starts paying**

When a long-standing customer agrees to pay for Claude API requests from their own organization, the developer doesn't have to start a fresh record. The existing one can be linked through Linked billing (beta), and it keeps both the ID stored in the developer's systems and the usage accumulated so far. The exception is an archived record, which can't be linked. This record, held in the developer's own Claude organization to represent the customer, is the user profile.